**Q: Syntax for `/autocompact` and `/advisor` from mobile/web in Claude Code Remote Control? And minimum versions?**

Both take their value as an argument when you type them from the Claude mobile app or claude.ai/code into a session running on your machine.

`/autocompact` works this way from Claude Code v2.1.221 and takes the window size:

```text
/autocompact 500k
```

`/advisor` works from v2.1.260 and takes the model, or `off` to turn the advisor off:

```text
/advisor opus
/advisor off
```

The two version requirements are separate, so a session on a release from v2.1.221 up to but not including v2.1.260 meets the `/autocompact` requirement but not the `/advisor` one.